At a civil engineering office, an agent that checks bridge load spreadsheets says it will run a script to total the columns, and then nothing more arrives. The developer sees no error and starts adding timeouts to the client.

On self-hosted Claude Managed Agents, the first thing to check is the worker. A worker is the process that executes tools such as `bash`, and it gets its work by polling the session's environment. A session without one can look healthy, because Claude's replies still come through. The pause begins at the first tool call that needs a worker, and the session reports no error while it waits.

The developer should confirm that a worker is polling the environment that this session uses. The session isn't lost: once a worker runs the waiting call, it carries on.